A publisher's team is splitting one shared setup into two, one for the news desk's tagging pipeline and one for the archive team. Before moving traffic, the lead developer asks which of their existing assets the new side will be able to reach.

Several Claude Platform resources belong to the workspace they are in, a workspace being the unit that separates teams or projects within an organization:

* Files created through the Files API
* Message Batches created through the Batch API
* Skills created through the Skills API

Requests running in the archive team's new workspace can't access files, batches or Skills in the old one, so the team creates the ones it needs in its own workspace. Prompt caches are isolated by workspace as well, on the Claude API and on some cloud platforms, so on the Claude API the two teams won't share cached prompts.